**`enableWeakerNestedSandbox` in Claude Code**

`enableWeakerNestedSandbox` is the Claude Code setting that unprivileged containers need in order to use the built-in Bash sandbox. That sandbox restricts the filesystem and network access of Bash, PowerShell, and Monitor tool commands, and it can be layered inside a container to add per-command restrictions on top of the container's own boundary. The setting is described under this error message:

```text
Can't mount proc on /newroot/proc
```